**`gh` commands that link an existing pull request**

The `gh` commands Claude uses to edit, comment on, close, or mark ready an existing pull request can link that pull request to a session's row in Claude Code's agent view, the research-preview screen opened by `claude agents`. Claude Code takes the pull request from the command's own output. When the captured output names no pull request, no link is created. `gh pr merge` is the common example, since it prints its result only to an interactive terminal.